**I administer Zoom Phone for several offices, and every team has set up after-hours and holiday routing differently. Can that be made consistent through code?**

The partner-built Zoom plugin for Claude, in Anthropic's knowledge-work-plugins repository, describes this case as call handling admin automation, one of the scenarios in its Zoom Phone skill. The approach is to use Zoom Phone's call handling APIs to standardize three kinds of routing: business, closed and holiday. It applies to three kinds of targets, namely users, auto receptionists and call queues, so the scenario reaches beyond individual users.